`/workspaces/{workspaceId}/assignment` is the Zoom Rooms API path for desk assignments. The partner-built Zoom plugin's `rooms.md` reference (anthropics/knowledge-work-plugins) shows that PUT sets an assignment (`setADeskAssignment`), GET reads it and DELETE removes it. Hot desk usage for a location is a separate call, `getHotDeskUsage`, on a different path.

```
PUT    /workspaces/{workspaceId}/assignment
GET    /workspaces/{workspaceId}/assignment
DELETE /workspaces/{workspaceId}/assignment
GET    /workspaces/usage
```